`requestID` is the Anthropic TypeScript SDK's name for the Claude API request ID on an SDK error, while a top-level response object exposes the ID as `_request_id`. TypeScript code reads other response headers with `.withResponse()`. The Rust SDK needs only one name for the ID: `request_id()` is available on responses and on errors. Its accessor for other headers is `.with_response()`.